A monthly bill of roughly $53 was the estimate for the cheaper way of hosting the Claude Code Agent demo on AWS. It assumed Spot instances with 1 vCPU and 4 GB of memory, and logs kept for three days. The breakdown was ~$0.40 for Secrets Manager, ~$1 for CloudWatch Logs, ~$2 for Backup, ~$15 for 50 GB of EFS and ~$35 for ECS Fargate Spot. The infrastructure README of the archived repository anthropics/riv2025-long-horizon-coding-agent-demo calls this its optimized configuration.